Two serializers can emit the same JSON with keys in a different order, or differ on a tool field that is at its default value. Neither difference is an edit for Claude API models with preserved thinking, such as Claude Opus 5.5, and neither is one turn sent as several messages. The `thinking` blocks are also outside the prefix comparison, although removing one from the middle or reordering them is still a break. `prefix_diff.py`, a Python script, mirrors these exemptions, and its header lists the smaller ones.